# Following One Note from the Agent to the Store

This passage traces a single note through a Claude Managed Agents memory store, the public beta feature that keeps small text documents across sessions.

A session starts with a read-write store listed in its `resources[]` array. Inside the container, the store is a directory at `/mnt/memory/<store-name>/`. During the task a user says that meeting summaries should be bulleted, and the agent saves this as a file in that directory. It has no memory-specific tool for the job. The available tools are the standard file tools: `bash`, `read`, `write`, `edit`, `glob` and `grep`.

The file does not stay in the container. Writes under the mount are persisted to the store, and they produce memory versions, the immutable snapshots (`memver_...`) that form an audit trail. A correction that the developer later makes from application code with `memories.update` is versioned the same way.

The route depends on the sandbox. On a cloud sandbox the directory is a FUSE mount. On a `self_hosted` environment it is a local copy at the same path, which the SDK worker reconciles with the store on an interval. There the note reaches other sessions only after a sync, and a conflict is settled in the store's favor.

Attaching looks identical in both cases, through `resources[]` at session creation, with two self-hosted restrictions. Such environments take no resource type other than `memory_store`, and memory stores are not available on self-hosted environments on Claude Platform on AWS or Claude Models on Google Cloud (Anthropic managed).

Because the note is replayed verbatim into later sessions, it must never contain credentials, API keys or tokens.